After reading that builders on Claude could give customers a no-retention option, Darnell, a backend engineer at a startup, wonders how his team would learn whether it qualifies and where the setup steps are written down.

The option is zero data retention with Enterprise Frontier Safeguards, shortened to EFS ZDR, which combines zero data retention with automated safety monitoring to help detect sophisticated misuse. Anthropic announced it in beta on December 17, 2026. It said then that companies eligible to offer EFS ZDR would be notified with instructions on how to get started, and it directed them to the developer docs to learn how to set it up. So if Darnell's startup is eligible, the starting instructions come in a notification, and the developer docs cover the setup.